**Q: Planning a rollback path. If we move live chats from Claude Fable 5.1 to Claude Fable 5.2 and later have to go back, does the reasoning survive both trips?**

Only the trip forward. Thinking blocks, which carry the model's earlier reasoning through a conversation, are compatible in one direction between these two models. Claude Fable 5.2 reads blocks that Claude Fable 5.1 produced, so a chat that moves from `claude-fable-5-1` onto `claude-fable-5-2` keeps its earlier reasoning. Claude Fable 5.1 can't read blocks that Claude Fable 5.2 produced. On a rollback, the API drops those blocks and the request still succeeds, so Claude Fable 5.1 continues without the reasoning that Claude Fable 5.2 did. Expect that loss for any conversation you send back.